**Q: I'm new to tracing. When I expand an `anthropic.environment.work` span for my self-hosted sandbox, what should I expect to find underneath it?**

Two kinds of child spans appear under it. First come the spans for the requests that the environment worker sends while it handles the work item; the environment worker is an Anthropic SDK helper that claims work items in a self-hosted sandbox. Second, there is a tool span for each tool that the worker runs for that work item. Tool spans are named with a fixed name, a space, and the tool name, for example `anthropic.tool_use bash`. The parent `anthropic.environment.work` OpenTelemetry span, one per work item, is emitted by the `ant` CLI and by the SDK in Python, TypeScript, and Go.